**Does turning on strict mode for my Claude tools mean user messages get kept after the call returns?**

As a rule, no. When a Claude API request uses strict tool use, meaning a tool definition carries `strict: true`, the prompts and responses are not retained beyond the API response. Two kinds of exception exist. First, a model can have its own data retention requirements, and those apply if you call that model. Second, content can be retained where that is needed to comply with law or to combat misuse. What strict mode does hold on to temporarily is the tool schema: it is compiled into a grammar and cached for up to 24 hours since last use.